The Anthropic Computer Use Demo, part of the anthropics/claude-quickstarts repository on GitHub, is a reference implementation in which Claude controls a Linux desktop. It runs as a Docker container, and a prebuilt image is published under this name:

```
ghcr.io/anthropics/anthropic-quickstarts:computer-use-demo-latest
```

The container can reach Claude in three ways: through the Claude API, through Bedrock, or through Vertex. Computer use, the capability of operating a desktop computer, is described in the demo's README as a beta feature.